For searching, reading and fetching documents there is a Google Drive connector, and for searching messages, reading channels and finding discussions there is a Slack connector. Both come in the `.mcp.json` file of regulatory-legal, the Regulatory Counsel Plugin in Anthropic's claude-for-legal repository. Further connectors for regulatory feeds depend on partner URLs being available; the fallback is RSS or email direct from the regulators.